`UserProfileID` is the `MessageCreateParams` property that links a Claude API message request to a user profile in the Anthropic C# SDK. Its value is the profile id returned by the profile methods. Profiles themselves are managed with three calls:

```csharp
client.UserProfiles.Create(...)
client.UserProfiles.Retrieve(id)
client.UserProfiles.List()
```

User profiles are non-beta, so the `MessageCreateParams` that carries `UserProfileID` is the one in `Anthropic.Models.Messages`, sent through `client.Messages.*`.